Reading every instruction file up front wastes context and memory, according to the workflow that Anthropic publishes for generating clinical trial protocols. Each step's markdown instruction file, called a subskill, is therefore opened only at the moment its step runs, and everything in it is then carried out. This rule is labeled "ON-DEMAND LOADING", and it is how the clinical-trial-protocol-skill in anthropics/life-sciences directs Claude to execute steps.